# Worked Example: A Large Partitioned Table with `/write-query`

Optimizing a query against a large partitioned table is one of the stated purposes of the `write-query` skill in the Data Analyst plugin (anthropics/knowledge-work-plugins). Its other purposes are translating a natural-language need into SQL, building multi-CTE queries (several named WITH-clause steps) with joins and aggregations, and supplying syntax for Snowflake, BigQuery, Postgres and other dialects. The skill gives this performance-critical request as an example:

```
/write-query We have a 500M row events table partitioned by date. Find the top 100 users by event count in the last 7 days with their most recent event type.
```

**Schema discovery.** If a data warehouse MCP server is connected, Claude is told to search for relevant tables and to inspect column names, types and relationships. It also checks for partitioning or clustering keys that affect performance, and looks for pre-built views or materialized views that might simplify the query.

**Writing.** Three performance rules bear on this request. Partition filters are used when available, especially date partitions, which fits a seven-day window on a date-partitioned table. Filtering happens early, with WHERE clauses pushed as close to the base tables as possible. A production query never uses `SELECT *` and lists only the needed columns.

**Dialect.** Date functions, string functions and window syntax must suit the user's dialect, and the `sql-queries` skill holds the details. Claude is also asked to note features such as BigQuery partitioning or Snowflake clustering.

**Presentation.** The reply has four parts: the complete query in a SQL code block, a brief explanation of each CTE or section, performance notes if relevant (expected cost, partition usage, potential bottlenecks), and suggestions for variations such as a different time range, a different granularity or additional filters.